Dev's search wrapper for a museum catalog accepts exactly two engines as fixed arguments. He expects to try a third soon, and last week a colleague created the wrapper around nothing and only noticed much later.

The constructor of the Python `Retriever` class in Claude Academy's course Building with the Claude API handles both problems. The `Retriever` wraps search indexes in a RAG (retrieval-augmented generation) pipeline and merges their results.

```python
class Retriever:
    def __init__(self, *indexes: SearchIndex):
        if len(indexes) == 0:
            raise ValueError("At least one index must be provided")
        self._indexes = list(indexes)
```

The `*indexes` parameter takes any number of objects that follow the `SearchIndex` protocol, meaning they have `add_document()` and `search()` methods. They are stored as a list in `self._indexes`. Passing none raises `ValueError` with the message "At least one index must be provided", so the colleague's mistake would surface at construction.